Tools, one of the Inspector's five tabs in the Claude Console session viewer, lists the tools that the agents of a Claude Managed Agents (beta) session are configured with. For those tools it reports call counts, failures, and median duration. Select a tool to see its individual calls, and from there jump to any call in the transcript. The viewer that contains this tab is open to Developers and Admins only.